Seventeen of 20 runs acted on a plan-file instruction in one measured Claude agent, while a block that forced reasoning registered zero engagement across the board. Two instructions in one scaffold thus had opposite outcomes, one largely followed and one ignored. Developers should expect this kind of split when they run an engagement census, the per-instruction tally of demanded artifacts in existing transcripts, rather than one verdict for the entire prompt.